**Space in program path for `sshHostCommands`: how do I quote it?**

*Tool is installed in a folder with a space in its name. Claude Desktop. What's the syntax?*

Wrap the program's path in single quotes inside the `command` field of the `sshHostCommands` entry, the setting that lets users create a remote machine from Claude Desktop:

```json
"command": "'/opt/Acme Tools/acme-dev' create"
```

Two limits apply. Quotes of either kind, single or double, need Claude Desktop v4.16336.0 or later, so check the version on your users' computers. They also work only around the path of the program, which means you can't use them to group an argument. Quoted arguments belong in a script: an executable one with a shebang line on macOS and Linux, or a `.cmd` or `.bat` file on Windows.